**How the `pptx` skill chooses an approach**

Anthropic's `pptx` skill (anthropics/skills on GitHub) starts from the fact that a `.pptx` file is a ZIP archive of XML files and then picks a method by task. Creating a new deck means writing a `pptxgenjs` script, built as a structured deck (one based on a theme, layouts, placeholders and sections) unless the user asks for a quick throwaway. Editing a deck or building from a template means unpacking it, editing `ppt/slides/slideN.xml` and zipping it again. Reading uses the first command below for content and the second for a visual grid.

```
python scripts/slide_text.py deck.pptx
python scripts/thumbnail.py deck.pptx
```